**I've run support teams for years, and agents always resist logging every step of an escalation. What case does Anthropic's plugin make for keeping that record?**

The customer-escalation skill in Anthropic's customer-support plugin lists "Document everything" as the last of its seven best practices, and it gives two reasons. The escalation trail, meaning the written history of an escalated issue, is valuable for pattern detection and for process improvement. Patterns have a practical role in the skill, since its criteria for escalating include the same issue being reported by 3+ customers and a recurring issue that was supposedly fixed. It also asks that all updates be documented in the ticket for an audit trail.